# Design Note: Handling Claude API Rate Limits in a Batch of Background Workers

## Context

Our team runs several background workers that call the Claude API under one organization. This note records how the workers should react to rate limiting and which assumptions they should avoid.

## Decision 1: plan for the organization, not the worker

Claude API rate limits are set at the organization level and are defined by usage tiers, the levels that determine an organization's limits. We therefore size our traffic by looking at the organization's usage as a whole, and we do not treat each worker as having an allowance of its own.

## Decision 2: let the response set the wait

When a rate limit is exceeded, the Claude API responds with a 429 error, and a `retry-after` header comes with it to say how long to wait. Workers use that header to decide when to try again. A fixed delay chosen by us was rejected because the API already supplies the waiting period.

## Decision 3: log the limit that was hit

Exceeding any one of requests per minute (RPM), input tokens per minute (ITPM) or output tokens per minute (OTPM) triggers the 429, and the error states which limit it was. Workers record that description, so we can tell whether call frequency, input volume or output volume is our constraint.

## Decision 4: keep limit values out of the code

An organization moves up through the usage tiers automatically as it reaches usage thresholds, so the limits that apply to us can change. Any limit values that we use for pacing live in configuration. Automatic advancement goes only as far as Tier 4, so our capacity forecasts do not count on automatic increases past that tier.